**Old code, new configuration, hidden checks**

Testing a Claude Code configuration change means pairing the code as it was before a task with the CLAUDE.md and `.claude/` of the branch under test. The run also should not find the checks that grade it, so `evals/` is deleted from its checkout, and grading relies on `cp -r evals /tmp/evals`, taken before any run starts.

```bash
git worktree add -q --detach /tmp/run "$(jq -r '.from' $eval)"
rm -rf /tmp/run/evals /tmp/run/.claude
cp -r CLAUDE.md .claude /tmp/run/
```

The copied files are then committed. Claude Academy's AI-native SDLC playbook does this per eval file (`$eval`), in a scratch checkout made with `git worktree add --detach` at the `from` commit.